NetSuite SuiteCloud is a plugin listed on the Claude marketplace, at claude.com/marketplace/plugins/netsuite-suitecloud. Its subject is the development of NetSuite SuiteCloud solutions, and the listing sums up that purpose in one line: "Develop NetSuite SuiteCloud solutions with SuiteScript, SDF, and best practices." The same listing describes the plugin as compatible with Claude.